**Why a Claude Code cloud run pushed to a `claude/` branch**

Changes that appear on a `claude/` branch reflect a default: the run pushes there when its prompt names no other branch. The code it worked from was a newly cloned copy of the default branch, unless a GitHub pull request event set it off. In that case the pull request's head commit is the starting point for the pull request's repository, provided that repository is listed first in the task. This is how Claude Code cloud scheduled tasks, once called routines and still in research preview, handle branches.